The billing lead at a private physiotherapy clinic wants an AI to summarise a month of customer complaints. Few of the messages contain clinical details. They mostly hold card numbers, account references, web links and the occasional network address pasted from an error screen, so he doubts that a tool aimed at patient records would help.

Redacta, a plugin on the Claude marketplace, covers more than patient identifiers. It also replaces general personally identifiable information (PII) such as URLs, IP addresses, payment cards and account numbers. These values get the same treatment as names or NHS numbers: Redacta substitutes labelled tokens for them, so that, according to its listing, the text can be safely shared or processed by AI. The four kinds of data in the billing lead's messages are the four examples of general PII that Redacta's listing gives.